**From submission to listing: the review pipeline behind anthropics/claude-plugins-community**

The GitHub repository anthropics/claude-plugins-community, now deprecated, describes itself as a read-only mirror of the community plugin marketplace for Claude Cowork and Claude Code. A mirror in this sense is a copy that receives its contents from somewhere else. Here the origin is Anthropic's internal review pipeline, and changes move in one direction, from the pipeline to the repository.

A plugin enters the process through a submission at clau.de/plugin-directory-submission. According to the repository's README, three things are true of every plugin that appears in the listing. It was submitted via claude.ai, it passed automated security scanning, and it was approved for distribution.

The listing itself is a single file, `.claude-plugin/marketplace.json`. This file is the list of community plugins available to install, and it is synced from the internal review pipeline every night.

This design explains how the repository treats direct contributions. A pull request is a proposal on GitHub to change a repository's files, and any pull request opened directly against anthropics/claude-plugins-community is closed automatically. The README gives the reason in one clause: "all changes flow from the internal review pipeline." An author who opened a pull request to add a plugin to `.claude-plugin/marketplace.json` would therefore see it closed, and would need to use clau.de/plugin-directory-submission instead.